Marco runs a small translation agency and already uses a Google account for his daily work. He wants to get into the Claude Console with those same credentials instead of waiting for a message in his inbox. The option that fits is "Continue with Google" on the Claude Console login page. When Marco clicks it, a modal (a window that opens over the page) asks for his Google email address and password. He types both and clicks "Next," and he is then authenticated into his Console account. The password he enters there belongs to his Google account, since a Console account cannot have a dedicated password of its own at this time.